A museum educator named Wen has been asked to write up his own year before meeting his director, and he is staring at a blank document. Running `/performance-review self-assessment` in Anthropic's human-resources plugin gives him a structure to fill.

The self-assessment template of the `performance-review` skill has six sections: Key Accomplishments, Goals Review, Growth Areas, Challenges, Goals for Next Period and Feedback for Manager. Under Key Accomplishments, Wen lists his top 3-5, describing each by its situation, his contribution and its impact as a measurable result. Goals Review is a table in which each goal from the last period is marked Met, Exceeded or Missed, with evidence of how he knows.

Growth Areas covers new skills, expanded scope and leadership moments. Challenges asks what was hard and what he would do differently. His next goals should be specific and measurable, and the final section asks how his manager can better support him.